Seventeen productivity apps, rebuilt from scratch, make up the workspace that the Claude marketplace lists under the plugin name Ambiguous. The stated reason for the rebuild is to make work flow from one app to another, across Docs, Mail, Chat, Sheets, CRM, Calendar and others. Both the count of 17 and the description of the apps as rebuilt come from the Ambiguous listing itself.